A backend developer named Tomasz has been asked by his manager to mark his Claude work with the team's billing label, and he can't find where to do it. His organization is on Claude Enterprise and has switched on tags for chats and sessions, a beta that Anthropic announced on December 11, 2026.

There are two ways in. Tomasz can open the + menu in the message box and select Tags, or he can type this command:

```
/tags
```

Either way, he then picks a value, for example a cost code like CC-1042. Tags can be added to a Claude chat, a Claude Code session, or a Cowork task. Once the work carries a tag, admins can see its spend by tag.